Rate limits only buy time against a determined agentic attacker, warns Anthropic's Zero Trust for AI Agents guide, which describes them as "friction, not barriers." They are still recommended, along with spending controls and circuit breakers that stop tools once usage passes set thresholds (or, under attribute-based access control, ABAC, departs from approved baselines). Containment of compromised or misbehaving tools comes from container sandboxes and/or microVMs that filter syscalls, limit file system mounts and restrict network access. The guide covers all of this under sandbox execution.